A logistics company ships a dispatch-helper plugin to its staff, and the platform engineer wants to freeze members on one known-good build. In the Plugins API, available to Claude Enterprise organizations only, this is a pin. An organization-owned plugin becomes pinned to a version, reported as `served_version_pinned: true`, in any of three ways:

- You choose the version with `POST /v1/organizations/plugins/{plugin_id}`.
- An administrator chooses the version in claude.ai.
- A member or an administrator publishes the version into the plugin, and the publish goes through.

The engineer should decide deliberately, because a pinned plugin stays pinned permanently and cannot be unpinned. The choice of version is still open to change: any of the three actions can pin the plugin again later, either to the same version or to another one.